Tomás, a mobile developer, has a release due tonight. His Claude Code requests fail with `Extra inputs are not permitted`, the error an endpoint returns when it rejects a request field. His laptop's software versions are managed by IT, and the team that runs the gateway won't look at his ticket until next week.

The main fixes are out of his reach for now: updating Claude Code (v2.1.304 or later for `context_management`, v2.1.305 or later for `defer_loading` or `tool_reference`), or configuring a gateway that drops the `anthropic-beta` header to forward it.

Claude Code has a fallback for this error, an environment variable:

```bash
export CLAUDE_CODE_DISABLE_EXPERIMENTAL_BETAS=1
```

It has to be set before launching Claude Code, so Tomás quits his current session, sets the variable in his shell and starts Claude Code from there.